**Worked example: sorting Zoom Phone operations into reads and writes**

A developer is building a Zoom Phone client and wants to know which operations are GET requests and which use POST, PATCH or DELETE. She works through the `phone.md` inventory in the Zoom plugin from Anthropic's knowledge-work-plugins repository, one tag at a time. A tag is a named group of operations.

Dashboard is settled quickly. All 11 of its operations are GET requests under `/phone/metrics/`, covering call logs, call QoS, past call metrics, location tracking and emergency services, so the whole tag goes in the read column.

Device Line Keys splits evenly on `/phone/devices/{deviceId}/line_keys`. The GET, `listDeviceLineKeySetting`, reads line keys information. The PATCH, `batchUpdateDeviceLineKeySetting`, batch-updates line key positions.

Carrier Reseller has one read among its four operations: `listCRPhoneNumbers`, a GET on `/phone/carrier_reseller/numbers`. That path also takes PATCH to activate numbers (`activeCRPhoneNumbers`) and POST to create them (`createCRPhoneNumbers`). The fourth is `deleteCRPhoneNumber`, a DELETE on `/phone/carrier_reseller/numbers/{number}`.

For the basic common area operations and their settings, she writes out two lists:

```text
Reads
GET    /phone/common_areas                                        listCommonAreas
GET    /phone/common_areas/{commonAreaId}                         getACommonArea
GET    /phone/common_areas/{commonAreaId}/settings                getCommonAreaSettings

Writes
POST   /phone/common_areas                                        addCommonArea
PATCH  /phone/common_areas/{commonAreaId}                         updateCommonArea
DELETE /phone/common_areas/{commonAreaId}                         deleteCommonArea
POST   /phone/common_areas/{commonAreaId}/settings/{settingType}  AddCommonAreaSetting
PATCH  /phone/common_areas/{commonAreaId}/settings/{settingType}  UpdateCommonAreaSetting
DELETE /phone/common_areas/{commonAreaId}/settings/{settingType}  deleteCommonAreaSetting
```

The lists show that settings are read from the path without `settingType`, while adding, updating or deleting a setting uses the path that names its `settingType`.